**Who reads files and runs commands in a dynamic workflow**

Every file read, file write or shell command in a Claude Code dynamic workflow is carried out by a spawned agent. If a fact-checking workflow needs the contents of a sales CSV, an agent opens it and hands its findings back as a return value. The coordinating layer has no filesystem or shell access of its own, so it delegates that work. That layer is the orchestration script, the JavaScript that Claude passes to the `Workflow` tool.